`client.messages` is the regular namespace of the Claude API TypeScript SDK, and it holds both cost optimization strategies. `client.messages.create` with `cache_control` provides prompt caching, which lowers the price of repeated context. `client.messages.countTokens` provides token counting, which reports input size before a request is made. Below, `system` is the system prompt and `messages` is the conversation.

```typescript
const countResponse = await client.messages.countTokens({
  model: "claude-opus-5-6",
  messages: messages,
  system: system,
});

const response = await client.messages.create({
  model: "claude-opus-5-6",
  max_tokens: 16000,
  cache_control: { type: "ephemeral" },
  system: system,
  messages: messages,
});
```